The `thinking.display` value `"titles"` puts thinking titles into the thinking blocks of a Claude Messages API response. A reasoning block holds zero or more titles, and only if the response is streamed. A progress update block holds at most one title. The value is in beta, so the request needs the header `thinking-display-titles-2026-12-01`. Since zero titles is a valid result, client code should cope with a reasoning block that has none.

```json
{
  "thinking": {"type": "adaptive", "display": "titles"}
}
```